Whatever access a person has on an external service is the access mirrored when they reach that service through Claude. They also authenticate every connection separately, and they can end a connection whenever they choose. These are the user controls that come with Claude connectors, the form in which Model Context Protocol (MCP) servers appear in Claude. Each individual user of a connector keeps all three.